**How to use the Claude Code debug log when something is missing after startup**

Some startup problems in Claude Code leave their details only in the debug log. These steps cover a missing command and a missing working directory.

1. Start from your shell with `claude --debug`.

2. If a skill or custom command is missing and the startup notice said "skill or command name refused", search the log for `[names]`. You get one line for each name that the notice counted.

3. Look for a line reading `<name> is not offered`. It means Claude Code refused the name that the item goes by, such as a skill's directory name, a command file's name or a command's subfolder. Such an item wasn't loaded, so the `/` menu omits it and Claude has no way to invoke it.

4. Check the line for character codes. Claude Code spells out some hidden characters, so `\u{200B}` marks a zero-width space at that spot in the name.

5. Correct the name. Rename the folder or file, edit the `name:` line, or shorten a name that is over 256 characters. Restart the session afterward, except when the file is in a directory that Claude Code watches for changes. A skill from someone else's plugin needs its author to rename it.

6. If a directory passed with `--add-dir` or listed in `permissions.additionalDirectories` is missing, search for "is a network path". Claude Code starts without a network path given at launch, and an interactive session sends that message to the debug log instead of showing it at startup.